Priya wrote a small TypeScript program, `webhook.ts`, that takes alerts over HTTP and pushes them into her coding session, and she wonders whether it needs its own terminal tab kept open all day. It doesn't. Her program is a Claude Code channel, an MCP server that pushes outside events into a session, and it gets registered in the MCP config like any other MCP server. A project-level `.mcp.json` in the same directory uses a relative path:

```json
{
  "mcpServers": {
    "webhook": { "command": "bun", "args": ["./webhook.ts"] }
  }
}
```

Claude Code reads this config at startup and spawns each server as a subprocess, so the HTTP listener comes up by itself on its configured port. Channels are in research preview, which means a custom one also needs `--dangerously-load-development-channels` at launch. Team and Enterprise organizations must explicitly enable channels.